**Worked example: reading one project document's metadata**

Suppose the shell variable `DOCUMENT_ID` holds the tagged ID of a project document, and the goal is to learn where the document lives, when it was created and what its hash is. The Claude API compliance endpoint Get project document metadata answers all three. The request passes the compliance API key as a Bearer token:

```bash
curl https://api.anthropic.com/v1/compliance/apps/projects/documents/$DOCUMENT_ID/metadata \
    -H 'anthropic-version: 2026-10-21' \
    -H "Authorization: Bearer $ANTHROPIC_COMPLIANCE_API_KEY"
```

A 200 response has this shape, shown with placeholder values:

```json
{
  "id": "id",
  "claude_project_id": "claude_project_id",
  "created_at": "2019-12-27T18:11:19.117Z",
  "filename": "filename",
  "md5": "md5",
  "mime_type": "text/plain",
  "size_bytes": 0,
  "user": {
    "id": "user_01WxYzAbCdEfGhJkMnPqRsTu",
    "email_address": "jane.doe@example.com"
  }
}
```

For the location, read `claude_project_id`, which is the project that the document belongs to. The top-level `id` is the document's own tagged identifier, distinct from the `id` nested in `user`, and `filename` is the document's filename.

For the date, read `created_at`, the creation timestamp in date-time format.

For the hash, read `md5`. In a real response it is an MD5 digest written in lowercase hexadecimal and taken over the UTF-8 encoded content. To confirm it, fetch the document from `GET /v1/compliance/apps/projects/documents/{document_id}`, encode the returned `content` field as UTF-8, and compute its MD5. The result matches the `md5` value.

One value in the sample is fixed and not a placeholder: `mime_type` is `text/plain` for every project document.